**Ending Claude's access to a third-party service**

Someone who no longer wants Claude acting inside an outside application can withdraw that access whenever they choose. Two places offer the control. One is the third-party service's own security settings, and the other is Claude's settings, where the person disconnects the custom connector. That connector is the link to the remote MCP (Model Context Protocol) server through which the permissions were granted, typically during an OAuth sign-in.